Patch files are what a user receives after leaving a latency search on a Claude API project to run alone. Each change arrives that way, as does the code written for timing, while the application's own files remain as they were. The experiments took place in a copy of the project, kept in a temporary directory already writable by the session, and no new branch was created for them. This is the required behavior of the claude-api skill's `/claude-api latency-optimize` workflow whenever the user is away.